While Claude Code refactored a module, Lena asked a few quick questions on the side. She pressed the left arrow to reread an earlier answer, as she always had, and it no longer took her back. Later, a key she used for explaining a shell command at an approval prompt also seemed gone.

Both come from Claude Code 2.1.257 (September 1, 2026). That release moved history browsing in `/btw`, the command for side questions, from `←`/`→` to `Shift+←`/`Shift+→`. The keys `[` and `]` work as an alternative. They step through recent side questions and back to the live answer, so Lena holds Shift with the arrow or presses `[`.

The second change was a removal: the Ctrl+E command explanation was taken off Bash and PowerShell permission prompts.